**Q: In the anthropics/claude-code repo, where do I control which hosts a Claude workflow job can connect to, and what actually blocks everything else?**

The list lives in `.github/egress-firewall.yaml`. It names the hosts that GitHub Actions jobs calling Claude may reach, in addition to any hosts that GitHub's firewall allows by default. The blocking comes from one setting in that file:

```yaml
mode: enforce
```

According to the repository's `CLAUDE.md`, `mode: enforce` is what makes the firewall block the remaining hosts, so it has to be kept. When a job needs a host that isn't listed yet, `CLAUDE.md` says to follow the header of `.github/egress-firewall.yaml` when adding it.